Checking real claims is safer than assuming them when an Anthropic federation rule will govern an Azure managed identity's access to the Claude API. Ask the platform's token endpoint for a token and decode the payload. Expect `iss` to read `https://login.microsoftonline.com/<TENANT_ID>/v2.0`, `sub` to equal `oid`, and `aud`, `tid`, `azp` and `exp` to be present. Those are the marks of a v2.0 Microsoft Entra token, whose `ver` is `"2.0"`. A v1.0 token names and fills its claims differently.